**Q: What status code and error type should my handler expect if something ends up in front of a late async tool result? Claude Messages API.**

A: Expect HTTP 400 with the type `invalid_request_error`. A late result is a `tool_result` block sent after a call's first result, for a call that was first answered with `status: "running"`. When other content precedes such a block, the error's message includes this text:

```text
`tool_result` blocks must come before other content
```

Match on that substring instead of the whole message, because most async tool error messages start with the path of the offending block or field. The API rejects the request before it calls Claude. Batch processing is an exception, since it doesn't support async tools: a batched request with the wait tool or a `tool_result` block's `status` field ends with an `errored` result instead of a 400.